# Migration note: moving a Safety Cases reviewer off `AnthropicFullAccess`

Teams on Claude Platform on AWS use the Safety Cases API to review messages that automated safety monitoring flagged. A reviewer who has been working under `AnthropicFullAccess` cannot simply switch to a narrower managed policy, since no other managed policy includes the four Safety Cases actions. The replacement is a policy that names them.

1. **Skip the read wildcards.** An `Allow` on `aws-external-anthropic:Get*` and `List*` grants none of the four actions. The same gap applies in reverse: a `Deny` on those patterns leaves all four usable by a principal that holds them.
2. **List the actions by name.**

   ```json
   {
     "Effect": "Allow",
     "Action": [
       "aws-external-anthropic:RevealAccountComplianceReviewCases",
       "aws-external-anthropic:RevealAccountComplianceReviewNotices",
       "aws-external-anthropic:RevealAccountComplianceReviewItem",
       "aws-external-anthropic:RespondToAccountComplianceReviewCase"
     ],
     "Resource": "*"
   }
   ```

3. **Decide whether the reviewer closes cases.** `RespondToAccountComplianceReviewCase` authorizes `POST /v1/compliance/review/cases/{id}/respond`, and a response closes the case. Drop that line for someone who should only look.
4. **Keep `Resource` as `"*"`.** The actions are account-scoped. IAM offers no way to confine them to the cases of a single workspace or a single region.
5. **Reconfirm who holds the role.** Because the reach is organization-wide, these actions belong only with principals trusted with every Safety Case and every flagged message in the organization. The same test applies to anyone who keeps `AnthropicFullAccess`, which still carries all four.